"No changes required" is true of the Python-only workflow and false of the parser around it when Claude's code execution tool is upgraded from `code_execution_20250522` to a current version. Claude's Python execution in the sandbox carries on exactly as before. The blocks that report the outcome are different, though: the Claude API sends Bash and file operation response types (`bash_code_execution_result`, `text_editor_code_execution_*_result`) instead of the earlier Python result blocks. The type to search for in response-handling code before upgrading is `code_execution_result`.